**Q: With the async Claude client in Java, I call `messageAccumulator.message()` on the line right after `subscribe()`. A reviewer flagged it. What's missing?**

You need to wait for the stream to end first. Async streaming in the Anthropic Java SDK doesn't block the current thread, so chain `.onCompleteFuture().join()` after `subscribe()` and only then ask for the message. The `MessageAccumulator`, which gathers streamed events into a `Message`, is called inside `subscribe()`:

```java
MessageAccumulator messageAccumulator = MessageAccumulator.create();

client.async().messages()
    .createStreaming(createParams)
    .subscribe(event -> messageAccumulator.accumulate(event).contentBlockDelta().stream()
        .flatMap(deltaEvent -> deltaEvent.delta().text().stream())
        .forEach(textDelta -> IO.print(textDelta.text())))
    .onCompleteFuture()
    .join();

Message message = messageAccumulator.message();
```

`createParams` is the `MessageCreateParams` for the request. Chaining on `accumulate(event)` lets the same lambda record each event and print its text.